The client-report skill in Anthropic's anthropics/financial-services repository builds its performance summary from two tables. The household table has rows for Portfolio, Benchmark and the +/- difference, across six periods: QTD (quarter to date), YTD (year to date), 1-year, 3-year annualized, 5-year annualized and ITD (inception to date) annualized. The second table goes account by account, with columns for type, value, QTD, YTD and benchmark, and ends in a total row.